Claude connectors, which link outside apps to Claude, are often used several at a time, Anthropic reported on April 23, 2026. The company said it had found that people connect multiple apps and use them together in a single conversation. Its illustrative example was a product manager who pulls a query from Amplitude, turns it into a Canva deck and drops the link into Asana for the team, all without leaving the conversation.